**When is `ending_at` required, and can RBAC groups be combined with projects?**

*Two questions on project-grouped reports in the Usage and Cost Analytics API: must I send an end time, and can I slice by RBAC group as well?*

For a request that groups by project or project tag (beta header `analytics-usage-cost-2026-08-24`), `ending_at` marks the end of the range. It's required in two cases: when the request sets `time_bucket_width`, or when it has another dimension. Another dimension means anything except `claude_project_id`, project tags, `cost_type`, and `token_type`, with `model` as one example.

RBAC groups can't be combined with this grouping. The same request can't group by `rbac_group_id`, and it can't filter with `rbac_group_ids` (`rbac_group_ids[]` in cURL). Breaking a grouping limit returns a `400` error.